Approve, swap or deny: those are the three responses open to a user when Claude arrives at a login during a browser task and asks for a stored 1Password item. The user sees in 1Password which item Claude requested and responds with biometrics. This approval step belongs to the 1Password integration for Claude, a beta feature on Mac that Anthropic announced on July 16, 2026.